**"A newer Claude API version exists. Why is my PHP app still on the earlier one?"**

No request to the Claude API goes out without an API version, and the Anthropic PHP SDK does not switch to the newest one as it appears. Requests stay on whichever API version was current when the SDK's installed major version came out. What moves the application forward is an upgrade to a new major version of the PHP SDK.